A developer on a photo-printing store has spent twenty minutes searching an SDK for a login method that would let shoppers use their Claude accounts. The search comes up empty because no SDK covers `auth.claude.com`, the host that handles Sign in with Claude (beta). The back end talks to it with plain HTTP calls.

In Python, two libraries do the job. `httpx` makes the requests, and `authlib` supplies `create_s256_code_challenge`, which turns a secret code verifier into the hashed challenge required by Proof Key for Code Exchange (PKCE):

```python
# Needs httpx and authlib
import secrets

import httpx
from authlib.oauth2.rfc7636 import create_s256_code_challenge

AUTH = "https://auth.claude.com"

code_verifier = secrets.token_urlsafe(64)
code_challenge = create_s256_code_challenge(code_verifier)
```

The `AUTH` constant is the base for URLs such as `https://auth.claude.com/oauth/authorize`, where the shopper's browser is sent to sign in.